A page previewed in the Code tab of Claude Desktop 6.6395.0 or later may load content only from `localhost` and a set of named hosts. For a Claude for Government member, that happens when the agency has saved a host list at any level applying to them. Saving a list with no entries triggers the restriction too, which leaves `localhost` as the only place content loads from. The list responsible is the **Allowed network hosts** setting on the **Config** page.